**Q: My `CwdChanged` hook in Claude Code wrote variables to `CLAUDE_ENV_FILE`. I thought those lasted the whole session, but they vanished after another `cd`. Why?**

Their lifetime is shorter than the session. `CwdChanged` hooks, which run when a shell command in the main conversation changes the working directory, do have access to `CLAUDE_ENV_FILE`, and variables written there carry into subsequent Bash commands. They persist only until the next `CwdChanged` event, at which point Claude Code clears them.

Your second `cd` triggered that event and removed the earlier values. Since the hook fires on every directory change, have it write the variables that the new directory needs each time it runs.